**Q: The outage is mitigated and I owe a postmortem. What can claude-tag-oncall draft for me?**

Use the `incident-postmortem` skill in the incident channel, where it runs after mitigation. It gathers the channel, the alert thread and the live data, then writes a one-screen, zero-context postmortem, meaning one readable by someone who has never seen the service or the incident. The draft covers what happened, impact with numbers, detection, a timeline with durations, why it happened, the fix, follow-ups with owners, and one before/during/after chart. A person edits and publishes it. If the oncall memory (the shared notes saved at team setup) holds a template for your team, the skill follows that template.